# Worked example: reading Pass@k results for Contextual Retrieval

A Retrieval Augmented Generation (RAG) system fetches document chunks for Claude to use in a response. Pass@k measures that fetching step. Every test query has a "golden" chunk, and Pass@k checks whether it is present among the first k results retrieved.

Consider three invented queries and the rank at which each golden chunk came back:

| Query | Rank of golden chunk | Passes at k=10? | Passes at k=20? |
|---|---|---|---|
| A | 2 | yes | yes |
| B | 14 | no | yes |
| C | 31 | no | no |

One query of three passes at k=10 and two pass at k=20. A score therefore means little without its k.

Now apply this to the Claude Cookbook guide "Enhancing RAG with contextual retrieval" (September 13, 2024). Its knowledge base was 9 codebases, pre-chunked with basic character splitting, and its evaluation set held 248 queries, each with a golden chunk. The guide first builds a basic pipeline to establish a baseline, then moves through Contextual Embeddings, Contextual BM25 hybrid search and reranking. Contextual Embeddings, which add relevant context to chunks before embedding, moved Pass@10 from about 87% to about 95%. Put differently, misses fell from roughly 13 queries in 100 to roughly 5.

A second figure in the same guide is easy to confuse with this one. Contextual Embeddings reduced the top-20-chunk retrieval failure rate by 35%. That result uses the top 20 chunks instead of the top 10, describes a reduction in failures, and was averaged across all data sources Anthropic tested instead of the codebase dataset alone.